At $8 USD per million input tokens and $40 per million output tokens, Claude Opus 5.5 and Claude Opus 5.6 have the lowest rates for faster output. The middle rate, $10 input and $50 output, belongs to Claude Opus 5 (research preview). The highest, $16 input and $80 output, applies to Claude Mythos 5.2 and Claude Fable 5.2. These figures are the premium prices for fast mode, apart from Claude Models on Google Cloud (Google managed), where pricing comes from Google Cloud.